**I looked for a retention toggle in Anthropic's Admin API and found nothing for Google's settings. Where is it?**

That change is made on Google's side. When preparing Enterprise Frontier Safeguards (EFS, beta) for Claude models on Google Cloud, call Google's `setPublisherModelConfig` with a gcloud access token. One call turns off both data retention and data sharing for one model:

```bash
curl "https://HOST/v1beta1/projects/PROJECT_ID/locations/LOCATION/publishers/anthropic/models/MODEL:setPublisherModelConfig" \
  -H "Authorization: Bearer $(gcloud auth print-access-token)" \
  -H "content-type: application/json" \
  -d '{
    "publisherModelConfig": {
      "claudeFeatureConfig": {"advancedAiEnabled": false},
      "dataSharingEnabledProvider": "MODEL_PROVIDER_UNSPECIFIED"
    },
    "updateMask": "claudeFeatureConfig.advancedAiEnabled,dataSharingEnabledProvider"
  }'
```

Repeat it for each project, model, and endpoint where either setting is on, filling in that endpoint's `HOST` and `LOCATION`, such as `aiplatform.us.rep.googleapis.com` and `us`. New projects can skip this. Cyber Verification Program users should ask their account team before running it.